**Q: How can I tell what the Accounting Email Listener from claude-agent-sdk-demos is doing while it runs, and how do I shut it down cleanly?**

The email-agent demo's Python listener reports to the console in real time. It prints how many accounting-related emails it found, the subject and sender of each one it labeled, and when the next check happens:

```
[2024-10-29 14:30:00] Checking for accounting emails...
  Found 3 new accounting-related email(s)
  ✓ Labeled: Invoice #12345 - October 2024... from accounting@company.com
  ✓ Labeled: Payment Receipt - Transaction... from payments@service.com
  ✓ Labeled: Monthly Budget Report... from finance@organization.com
  Successfully labeled 3 email(s) as 'finance'

Next check in 5 minutes...
```

Press `Ctrl+C` for a graceful stop. Before exiting, it displays the total number of emails processed.